Before writing any application code, a DevOps engineer named Lars wants to try changing a Slack channel's Claude Tag settings from his terminal. He has an API key in `ANTHROPIC_API_KEY` and the channel's identifier, which starts with `slch_`, in `ID`.

The Claude API's beta Update Slack Channel endpoint can be called with curl:

```bash
curl https://api.anthropic.com/v1/organizations/claude_tag/slack_channels/$ID \
    -H 'Content-Type: application/json' \
    -H 'anthropic-version: 2026-10-21' \
    -H 'anthropic-beta: experimental-claude-tag-2026-10-21' \
    -H "Authorization: Bearer $ANTHROPIC_API_KEY" \
    -d '{
          "settings": {}
        }'
```

The endpoint's method is POST, and the key travels as a bearer token in the `Authorization` header. Here `settings` is empty, and settings left out of an update are unchanged. For a real change, Lars puts the settings inside that object, remembering that null clears a setting so the channel inherits it. Group direct messages return 400.